**Four requesters under two Inference hooks scopes**

Whose prompts reach the AI security server? In a Claude Enterprise organization with Inference hooks, the answer comes from the **Who is inspected** section, all of which sits behind the **Limit by role** switch. Turning the switch on sets **Inspect** to **Everyone except excluded roles**, and you can change it to **Only selected roles**.

Take a custom role named `analysts`. In scope A it is the only excluded role. In scope B it is the only selected role.

| Member | Scope A: `analysts` excluded | Scope B: `analysts` selected |
| --- | --- | --- |
| Mei: set to **Custom roles**, holds `analysts` | Left out | Inspected |
| Tomas: set to **User**, holds `analysts` | Inspected | Not inspected |
| Ife: set to **Owner**, holds `analysts` | Inspected | Not inspected |
| Raj: set to **Custom roles**, holds only an unlisted role with **All capabilities** | Inspected | Not inspected |

Raj's row shows that broad **Capability access**, whether **All capabilities** or **All generally available**, doesn't bring a role into scope B; the role has to be selected. A **Primary owner** is treated like Ife.

Scope A affects Mei's interactive sessions, and her uploads too. With **Check files** (beta) on, her files get no check, and the organization's size limit doesn't apply to her. If `analysts` weren't excluded, the list would be in its default empty state and every governed request would be inspected.

Scope B has two further gaps. Requests without a member, such as those made with API keys and Claude Tag conversations in Slack, go uninspected. And if Mei lost the role, no member set to **Custom roles** would hold it, so no member would be inspected.